A property management company wants one command that sets up a fresh workspace for a new region and places a maintenance-ticket agent inside it. The developer drafts a single Terraform configuration holding both `anthropic_workspace` and `anthropic_beta_agent`.

A single `terraform apply` can't do both jobs with the Anthropic Terraform provider (beta). On the Claude API the credential decides the workspace, and the provider signs in before it plans, when the new workspace doesn't exist yet.

Two configurations solve it. The first creates the workspace. The second holds the Claude Managed Agents resources and runs with a credential for that workspace. Its provider block also sets `workspace_id`, so the provider stops if the credential acts somewhere else. With both variables declared, the block reads:

```hcl
provider "anthropic" {
  organization_id = var.organization_id
  workspace_id    = var.workspace_id
}
```